`ListModels` and `GetModel` are the two AWS IAM actions for model routes on Claude Platform on AWS, both using the `aws-external-anthropic` service prefix. `ListModels` authorizes `GET /v1/models`, the collection route. `GetModel` authorizes `GET /v1/models/{id}`, which addresses one model by its ID. CloudTrail places both among Data events, its class for high-volume, data-plane operations.